**Q: I'm new to this, and all a broker sent me was a short teaser email about a property. Do I need a full offering memorandum before the Radix Underwriting plugin for Claude can set up a deal?**

A: A full offering memorandum (OM) isn't required. The plugin's `create-deal-from-docs` skill creates and fills in a Radix deal from whatever the user provides about a property. According to the Claude marketplace listing, that can be an OM, a flyer, a broker teaser or email, a property website, or just a rent roll and/or a T12. A rent roll lists a property's units and their rents, and a T12 is its operating statement for the trailing twelve months. The broker's teaser email is one of the accepted starting points.